**The `Origin` header and browser requests to the Claude API**

`Origin` is a header that browsers add to requests. When a Claude API request includes it and a setting on your organization or workspace blocks requests sent directly from a browser, the API answers with a 401 whose message begins `CORS requests are not allowed for this Organization`. Your credential is not the cause. Nothing you change in the browser request fixes it, so send the request from your own back end.